# Granular OAuth Scopes for Zoom Commerce

The Zoom plugin in the GitHub repository anthropics/knowledge-work-plugins is a Claude plugin for planning, building and debugging Zoom integrations. Its oauth skill includes a reference file, `partner-built/zoom-plugin/skills/oauth/references/granular-scopes.md`, which pairs each Zoom API endpoint with its granular scopes. A granular scope is a colon-separated string that names a product, an action and a resource.

For four groups of Zoom Commerce endpoints (Platform, Product Catalog, Quote and Subscription), every scope in that file ends in `:admin`. No version without the suffix is listed. The strings share one pattern:

```
zoom_commerce:<read|write>:<resource>:admin
```

The Platform group deals with files attached to a quote or a deal registration, and its resource word is `file`. Two endpoints read: one gets details of all the associated files, and one downloads a file. Both are listed under `zoom_commerce:read:file:admin`. The third endpoint uploads an attachment PDF file in the context of a deal registration or quote, and it is listed under `zoom_commerce:write:file:admin`.

Product Catalog has a single scope, `zoom_commerce:read:product_catalog:admin`. It covers getting the details for a Zoom product or offer, getting the pricebook in a downloadable file, and getting the Zoom Product Catalog for a Zoom Partner.

Subscription is also served by one read scope, `zoom_commerce:read:subscription:admin`, across five endpoints. Two of them take a subscription number and return either the subscription's details or its changes/versions. Two more return a Zoom partner's paid subscriptions and its trial subscriptions. The fifth gets trial details for an end customer, looked up by Zoom account number or by trial ID.